**Q: I recall that the confidence band in cash-flow-snapshot has a ceiling of 50%. Is that so, and what's the formula?**

Yes, the cap is ±50%. The cash-flow-snapshot skill in Anthropic's Small Business plugin uses this formula:

```
band_pct = weighted_avg_stddev_days / avg_payment_lag_days
low  = net_cash × (1 − band_pct)
high = net_cash × (1 + band_pct)
```

The band is the weighted average standard deviation of payment lag in days, divided by the average payment lag in days, and `net_cash` is inflows minus outflows. `band_pct` is rounded to one decimal place. The cap exists because higher variance means the data is too thin to model, and the skill tells Claude to flag that situation instead.